**`verified_origin: false` on a localhost MCP server: has Anthropic flagged it as malicious?**

No such judgment is implied. In the `tool_info` object that Inference hooks (Claude Enterprise only) attaches to each tool call sent to your AI security server, `false` means only that Anthropic hasn't confirmed the origin. The value is `true` solely when Anthropic connects to the server itself, and the field accompanies every `origin`.

Seeing `localhost` is legitimate too. `origin` appears on some third-party tools and holds the scheme, host, and non-default port of the server's URL, which can be a private or local address.

Be careful with the opposite case. When `origin` is missing, the server's address is unknown to you, and your policy shouldn't read that absence as a sign the tool is safe.